No spare pods waiting on your GKE cluster? That matches how the `cma-sandboxes` Helm chart for Claude Managed Agents (beta) behaves, because Google Kubernetes Engine is excluded from its warm pool, the set of pods held ready for new sessions. On other clusters, Amazon EKS among them, the chart holds two such pods unless you change the number. The setting that holds this number is `sandbox.warmPoolSize`.